Scan Codebase, the whole-repository option of the beta Claude Security plugin for Claude Code, reports five things with every finding. These are a severity, a CWE category (CWE stands for Common Weakness Enumeration, a classification of software weaknesses), the potential impact, reproduction steps, and a suggested path to remediation.